Drafting prior authorization requests, working on appeals of denied insurance claims, sorting patient messages, and producing clinical notes from recorded visits are the four kinds of healthcare work Anthropic singles out for Claude. On claude.com/solutions/healthcare they carry these titles: "Prior authorization," "Insurance claims appeals processing," "Care coordination and patient messaging triage," and "Ambient scribing for clinical documentation." Together they form the featured use cases of Anthropic's healthcare solutions page.